"Moda - Slides and Designs" is a plugin listed in the Claude marketplace at claude.com/marketplace/plugins/moda. Its tagline reads "Fully editable PowerPoints, Meta ads, motion graphics & social." The listing presents Moda as a design canvas that Claude can work on, meant for presentations, sales collateral, and marketing assets, and the page offers an "Add to Claude" link.